# Design note: an assistant that persists, and the controls around it

Claude Tag (beta, Team and Enterprise plans) succeeds the earlier Claude in Slack. It occupies the same place in Slack, and familiar habits carry over. The additions concern continuity and independence: context that lasts across days, follow-ups that Claude schedules for itself, proactive check-ins, and an identity of its own. Several of these additions come with a matching rule or control.

**Lasting context comes with boundaries.** Claude Tag needs remembered context to do its work, so it retains channel and workspace memory after a task ends instead of discarding it. Memory and activity respect channel boundaries, and admins are able to review what Claude remembers or delete it.

**Standing work can be seen and stopped from the channel.** Since Claude can follow up without a new request, people in a channel have a way to find out what is set up. In any channel, a person can ask:

```
@Claude what triggers do you have set up here?
```

That request shows the channel's standing work and lets the person turn it off.

**Identity follows the surface.** When Claude works in a channel, the work is attributed to the organization's Claude identity. Everyone in that channel works with the same Claude, so anyone can steer it or continue where it stopped. A direct message is different: the work there runs on the account of the person who is messaging, with the capabilities enabled in that account, such as web search and connected tools.